A project in Claude Code Projects is a single ongoing conversation in which Claude coordinates a stream of related work on your behalf. You describe what needs doing, and Claude starts a thread for each task. Those threads run in parallel as cloud sessions, and they share the same repositories, instructions, and memory. Projects is in public beta on the Pro, Max, Ultra, Team, and Enterprise plans.